**Concrete examples of grouping Agent Skills by department?**

Three role-based bundles, meaning sets of Agent Skills grouped by organizational role, show the pattern:

- **Finance:** report generation, data validation and audit preparation.
- **Engineering:** code review, deployment workflows and incident response.
- **Sales:** CRM operations, pipeline reporting and proposal generation.

Each list matches work that the role does day to day. An engineer's agent carries the incident response Skill and has no proposal generation Skill, while a salesperson's agent has the reverse. When you build bundles for your own departments, include only the Skills relevant to that role's daily workflows, so that each user's active Skill set stays focused.